# Checklist: before starting a Claude browsing task from the web or a phone

A browsing task can begin away from your desk if your preferred browser is ready. The preferred browser is either the built-in browser that comes with Claude Desktop or Claude in Chrome, the extension that lets Claude work in your own Chrome. What "ready" means depends on the browser and on where you start.

**With the built-in browser**
- [ ] Claude Desktop is open on your computer.
- [ ] Claude Desktop is online.

**With Claude in Chrome, starting from the web**
- [ ] Chrome is open.
- [ ] The extension is signed in.
- [ ] A computer is connected, if your organization requires trusted devices or if your message box shows **Chat** and **Cowork** (the legacy layout). In other cases no connected computer is needed.

**With Claude in Chrome, starting from your phone**
- [ ] The conversation has a connected computer. The desktop app doesn't have to be open.

**On a Team or Enterprise plan**
- [ ] The browser you intend to use is available to you. An owner controls both the built-in browser and Claude in Chrome, so ask your admin to check the browser use settings if either is missing.

A task already running in the built-in browser doesn't tie you to the screen. At the computer you can follow it in the side panel, which is also where links you select in the conversation open, or you can move on to something else. After you leave, you can keep steering it from the web or your phone while Claude Desktop stays open and online.